**Delegated work that survived the rollback**

Tomás maintains a Python agent, built on the Claude Agent SDK, that tidies a game studio's scripts. The main conversation fixes core files and hands test cleanup to a subagent. When he rolled back a bad run, the core files reverted, yet the test files kept their changes.

The rollback relies on file checkpointing: with `enable_file_checkpointing=True`, the SDK backs up files before edits, and `rewind_files()` restores them. Edits applied by a subagent aren't tracked. One kind of delegated work is: a skill with `context: fork` running in the foreground. For other subagent edits, a rewind reverts them only in files that the main conversation had already edited itself.

Since his main conversation never touched the test files, Tomás uses git to revert those, and keeps `rewind_files()` for the files the main conversation edited.